Automatic caching asks for a single addition to a Claude Messages API request body, placed at the top level rather than inside a content block:

```json
{ "cache_control": { "type": "ephemeral" } }
```

The system then sets the cache breakpoint, the point where the cached prefix ends, on the last cacheable block. Every platform offers this mode except Amazon Bedrock (`bedrock-runtime`). Requests sent there with the top-level field fail with a 400 error, and they should carry explicit cache breakpoints, meaning `cache_control` on individual content blocks.